A procurement lead has been asked to shortlist one AI product for an entire pharmaceutical company. Before drafting her criteria, she looks for a peer that made the same choice and stated its reasons.

Bristol Myers Squibb (BMS) is such a peer. In May 2026, BMS selected Claude Enterprise as its company-wide AI platform. Anthropic's case study "Speeding up new medicine discovery" lists three reasons for the choice: its agentic capabilities, its security posture for regulated environments, and its rapid pace of innovation. BMS was not new to Anthropic's models at that point, since it had been using Claude since 2023. The procurement lead can note those three criteria as the reasons reported for BMS, together with the May 2026 date of the decision.